**Where does the lead agent declare its helpers, and can I hide a vault credential from one of them?**

**Answer:** In a Claude Managed Agents (beta) lead/fetcher/writer split, the session runs the lead, which names the web-reading fetcher and the file-changing writer in the `predefined_agents` list of its `subagents`. Java and PHP spell it `predefinedAgents`; C# and Go use `PredefinedAgents` and `Subagents`.

The split won't hide a credential. Agents in one multiagent session share the sandbox, its files, and the vault credentials, and only their tools and conversations are separate. For stronger isolation, run two sessions, each with its own environment and vault, and let your application pass nothing between them except fixed fields such as an order ID.